**My Claude Code subagents are burning through usage. How do I make them cheaper?**

Two changes help. First, match the model to the job. A subagent is a helper Claude delegates work to, and when its work is simple, put this line in its definition:

```
model: haiku
```

Collecting the files that import a module or checking links in the docs doesn't need the bigger model, and Haiku costs a lot less per request.

Second, ask for short summaries back. One reason to use a subagent is to keep long output out of your main conversation, and twenty lengthy results would fill your context anyway.